**I ran `ant auth login`, yet Claude Code still uses my Max subscription. Don't Anthropic profiles outrank `/login`?**

Only under a condition. Anthropic profile and federation credentials, the ones used by the `ant` CLI and Workload Identity Federation, sit sixth in Claude Code's precedence order. Subscription OAuth credentials from `/login` sit seventh and are the default for Claude Pro, Max, Ultra, Team, and Enterprise users.

A profile written by `ant auth login` earns the sixth spot only when you name it in `ANTHROPIC_PROFILE`. Left unnamed, it drops below `/login`, which explains what you're seeing. Name it, for example:

```bash
export ANTHROPIC_PROFILE=default
```

If `/login` saved a Claude Console API key, that key still ranks above the profile. Check `/status` for a `Profile` row to confirm.